**Q: I'm new to the ClinicalTrials.gov connector in Claude. I want lung cancer studies that are still taking patients in one state, late-stage only. Can it narrow things down like that?**

Yes, that is a job for `search_trials`, the connector's primary discovery tool. It finds trials by condition (such as "lung cancer"), intervention (a drug or treatment name), location (city, state or country), sponsor, recruitment status and development phase. Status values include RECRUITING and COMPLETED, and phases run from PHASE1 to PHASE4. Your request maps onto condition, location, RECRUITING status and a phase such as PHASE3.

The tool also supports Boolean operators for combining terms, along with medical synonym expansion.